**Architecture decision record: per-agent tokens for the ticket MCP server**

**Context.** Our agents run on self-hosted Claude Managed Agents and call a ticket MCP server that is protected by an OAuth authorization server. Today we supply the access token ourselves. We run Keycloak, the open-source server.

**Decision.** We adopt workload authorization grants (WAG), a beta part of agent identity. Our Managed Agents server will sign a grant, meaning a short-lived JWT, and trade it at the authorization server for an access token issued to each agent. Keycloak will act as that authorization server.

**Consequences.**

1. *Keycloak needs work.* It can accept grants only with extra setup. Its entry under `agent_identity.wag.authorization_servers` has a `urls` list, and that list will hold a single value, the full URL `https://mcp.example.com/tickets`, since with Keycloak only one MCP server's full URL may be listed.

2. *The token represents an agent.* A grant identifies the agent and not the engineer who is talking to it. Everyone who may start the ticket agent's sessions or message them works with that agent's access, so those permissions deserve the same review as access to the tickets.

3. *Scope is not fixed on our side.* By default, each caller with a role on the Managed Agents server can create agents and vaults, which includes choosing the scope to request. The limits that count are the ones in the authorization server.

4. *Rules must be narrow.* An authorization server rule that is wider than one agent lets other agents in. Given point 3, that could include an agent that a colleague with a role creates next month. We will write the rules for specific agents and treat any wider rule as a deliberate exception.